"Open, apply, save as new" is a sequence in the Claude for Manufacturing plugin used by `design-space-explore` and by path B of `rfq-to-quote`, the path that adapts a prior part's model. Before any parameter changes, the open model is copied to a new name and the copy becomes the active document. The active document's name is read back before the first write, and parameters are applied in the new document only. The prior model is never saved, never edited in place and never active during a write. The sequence has not been run through the connector in the repository.